Sofia wrote one helper for a nightly cleanup job: whatever gets removed, whether a skill or a batch of messages, the helper prints the generic identifier from the response. After SDK upgrades she learns that the field she relies on is marked as deprecated for more and more resources.

The Anthropic TypeScript SDK moved delete responses toward ID fields named after the resource, in stages. Version 1.21.0 (2026-12-14) added `skill_id`, `message_batch_id` and similar fields to delete responses and deprecated their `id`. Version 1.23.0 (2026-12-18) did the same for Claude Tag delete responses. Version 1.24.0 (2026-12-21) extended resource-named ID fields to more delete responses, again deprecating `id`. Sofia replaces her single lookup with one per resource: `skill_id` after deleting a skill, `message_batch_id` after deleting a Message Batch, and the matching named field for the others.